Silent invalidators are the suspects when Claude API prompt caching yields no cache hits on requests meant to share a prefix. Caching is a prefix match, so any byte change in the prefix invalidates everything after it. Typical culprits in Python code are `datetime.now()` or a UUID in the system prompt, `json.dumps()` with unsorted keys, and a tool set that varies between requests. The symptom is this value staying at zero across repeated calls:

```python
print(response.usage.cache_read_input_tokens)
```